**Q: When a new model launches I just look at its public scores to decide whether to switch. Why would a course make me build my own benchmark?**

Public scores say little about your own work, and new models come out often. That is the reasoning in the Claude Academy course AI Fluency for Scientists (beta), which has you build a five-task benchmark, a repeatable way to measure whether AI is getting better at the tasks you care about.

With the benchmark in place, you can tell in minutes whether a newly released model is better at your work. The section that covers it, "Set benchmarks for the progress that matters to you", also has you decide in advance what you will do when AI does improve at those tasks.